**Worked example: tracing a Claude API request to its costs, keys and files**

A developer finds these headers in the log of a successful Claude API call and wants to know where the request was accounted for:

```http
HTTP/1.1 200 OK
request-id: req_018EeWyXxfu5pfWkrYcMdjWG
anthropic-organization-id: 0d0e7a3b-52f1-4c7e-9a51-3f6f2f7c1b9e
anthropic-workspace-id: wrkspc_01JwQvzr7rXLA5AGx3HKfFUJ
```

The last line names the workspace, a subdivision of the organization, that the API key or access token resolved to. A `wrkspc_` ID appears even when the workspace is the default one, so the value alone does not say which kind this is.

*Step 1: accounting.* The request counted toward the usage, cost and rate limits of `wrkspc_01JwQvzr7rXLA5AGx3HKfFUJ`. In the Usage and Cost Analytics API, she looks for rows whose `workspace_id` equals that value.

*Step 2: keys.* In the Admin API, a Developer API key has a `scope` field holding the ID of the workspace it is scoped to. Matching on it shows the keys scoped to this workspace. Both this match and the one in step 1 also work for the default workspace, since each field carries the same ID as the header.

*Step 3: default or not.* Using an Admin API key, she passes the ID to Get Workspace. The default workspace would be returned with `"name": "Default"`.

*Step 4: resources.* On the Workspaces page in the Claude Console she finds the name that goes with the ID. She then chooses that name in the workspace picker on a page such as Files. The same route locates sessions, message batches and skills.